**Q: I get that an app can use both Zoom chat APIs, but I can't picture why I'd bother. What would that look like in a real product?**

The team-chat API Selection Guide in the partner-built Zoom plugin for Claude gives the example of a task management app. When a user creates a task, the app calls the Zoom Team Chat API, which posts as the authenticated user, and the message appears as "User created task #123". Reminders go through the Zoom Chatbot API, which posts as the bot: "Task #123 is due today [View] [Snooze]". The split follows what each API can do. The creation notice should look like it came from the person, while the due-date reminder carries View and Snooze buttons, which only the Chatbot API supports.